**Q: An email pitching my services to one prospect can't be an advertisement, since it only has one recipient. Right?**

Not always. According to the SEC compliance checklist in Anthropic's Claude for Financial Advisors plugin (rules as of July 2026), a communication offering advisory services counts as an advertisement under Rule 206(4)-1, the Marketing Rule, when it goes to one or more persons and includes hypothetical performance, such as backtests, projections or targets. A single recipient is enough in that case.

The checklist gives two exceptions. The message is not caught by this test if it responds to an unsolicited request for that hypothetical performance, or if it goes to a private fund investor in a one-on-one communication.